**Q: One of our software vendors emailed asking us to apply for "EFS." Is that the regular application everyone fills out?**

No. When a software vendor is the one asking, your company follows a separate process called "Apply from a vendor's link" and skips the standard application. EFS stands for Enterprise Frontier Safeguards, an Anthropic program that is in beta. It is gated by approval: a company can turn EFS on only after Anthropic has approved it. The standard application is the route for companies that weren't sent by a vendor, so the first thing to settle is whether your request came from one. In your case it did, which puts you on the vendor's-link route.